# Design Note: Measuring and Auditing Intent Capture

**Context.** Anthropic's AI-native SDLC playbook (Claude Academy) changes how an idea reaches engineering. The traditional path runs through backlog entries, user stories, story points and refinement meetings, with ownership transferring at each handoff and the result drifting several steps from the originator's meaning. The AI-native path has the originator brainstorm with Claude and write `intent.md`, a Markdown proto-spec, without first persuading someone on the product team to write it up. Repeat processes are encoded via skills. This note covers the evidence and metrics for that step.

**Evidence.** Every `intent.md` is committed to the intent home, the shared, version-controlled location that the product owner watches. The committed file is the governance evidence, and Git history there logs its author, timestamp and complete revision history. Approval belongs to the product owner. The decision on whether an intent goes into Stage 2: Design is recorded as the merge or the closing review.

**Leading indicator.** Measure how long it takes to get from the first conversation to a committed `intent.md`. The intent home's Git history supplies the reading, because it records author and timestamp. The expected movement is from a multi-week elicitation and refinement cycle down to hours.

**Lagging indicator.** Track the survival rate, defined as the share of `intent.md` files that the product owner accepts into Stage 2: Design rather than closes. Acceptance shows up as the merge of the artifact, and rejection as a closed review.

**Additional count.** Alongside the survival rate, count the changes made to `intent.md` after the first `spec.md` commit for the same change.